**Our company already bought Claude Enterprise through AWS Marketplace. Won't Claude Platform on AWS just attach to that organization, since it's all AWS anyway?**

It won't. Every sign-up for Claude Platform on AWS through the AWS Console provisions a new Anthropic organization tied to your AWS account. That organization is separate from all others your company has with Anthropic, and this includes a Claude Enterprise organization procured through AWS Marketplace. Claude Enterprise is a claude.ai chat plan, not an API platform.

In-place conversion doesn't exist either. An organization you already run, for example one on the first-party Claude API, can't become a Claude Platform on AWS organization. Treat a move as a cutover to the newly created organization.